**Q: I'm new to Claude Managed Agents and have several hundred documents to review. That won't fit in one conversation. Do I have to write my own code to split the job up among agents?**

You don't have to, because dynamic workflows, a beta feature of Claude Managed Agents, covers this case. You describe the work, and the agent that your session runs writes a workflow for it. A workflow is a program that runs other agents, gathers what each of them returns, and merges the results.

This lets the agent take on a job that is too big for a single conversation, and reviewing hundreds of documents is a typical example. To make the feature available, turn on the `workflows` setting in the agent's `multiagent` block (`Workflows` and `Multiagent` in C# and Go).